Two resolution targets are useful when assessing ticket routing with Claude or another system. Settling 70–75 percent of tickets in the first customer interaction is the typical industry range, with 80 percent or more among top performers; this share is the first-contact resolution rate. Closing non-critical issues in under 24 hours from start to finish is what many organizations aim for, although industry and complexity cause wide variation; this duration is the average handling time.